**Q: Our internal MCP server is at `http://tools.example.com/mcp`. It's up and running, so why can't the Claude add-in for Word connect to it?**

The `http` scheme is the obstacle. The Claude for M365 add-in's page loads over `https`, and the browser blocks requests from that page to an `http` address like yours. The add-in gets no response, and the connector shows an error such as "Failed to fetch" or "Load failed".

For add-ins deployed through Amazon Bedrock, Google Cloud Vertex AI, Microsoft Foundry or an LLM gateway, the fix has two parts. First, serve the MCP endpoint over `https`. Second, list the `https` address for the connector in place of the `http` one. If the error remains, check your network allowlist and the server's CORS headers.